The DPA playbook is the part of the privacy-legal plugin's practice profile, in Anthropic's claude-for-legal repository, that records a team's positions on data processing agreements (DPAs). It covers sub-processor notice, deletion, audit, liability, international transfers and standard contractual clauses (SCCs), and holds them both as processor and as controller. A separate section named People lists the data protection officer (DPO), the privacy team, the engineering liaison, outside counsel and the escalation chain. Both can be edited through `/privacy-legal:customize`.